`daily-summary.ts` is an example listener in the email-agent demo of Anthropic's claude-agent-sdk-demos repository, stored at `agent/custom_scripts/listeners/daily-summary.ts`. A listener is a TypeScript file that exports a `config` and an async `handler` that runs when an event fires. This one has the id `daily_summary` and the name "Daily Email Summary", and it shows a summary of unread emails every morning at 9am. Its event is `scheduled_time`, so the handler's first argument is `data: { timestamp: Date }` rather than an `Email`.

```typescript
export const config: ListenerConfig = {
  id: "daily_summary",
  name: "Daily Email Summary",
  description: "Shows a summary of unread emails every morning at 9am",
  enabled: true,
  event: "scheduled_time"
};
```